After reading pages of figures on a software company, an investment committee chair asks for the argument in words: why buy it, what could go wrong and who runs it.

The datapack-builder skill, from the Investment Banking plugin in Anthropic's financial-services GitHub repository, ends its standard Excel workbook with Tab 8, Investment Highlights. This tab is a narrative summary of the key points of the investment thesis, the reasoning behind a proposed investment. The skill tells Claude to include a detailed writeup of competitive strengths, growth opportunities and strategic initiatives, risk factors and mitigation strategies, a management assessment and track record, and an investment thesis summary. The writing uses clear headers, bullet points and concise paragraphs. The chair finds the case for buying under strengths and growth opportunities, the downside under risk factors, and the leadership under the management assessment.